**Q: Can you give a concrete example of a Claude Skill? The definition feels abstract to me.**

Anthropic's own example, from its "Skills explained" guide dated March 5, 2026, is a brand guidelines Skill. A Skill is a folder of instructions, scripts and resources that Claude loads when a task calls for it, and this one would contain a company's color palette, typography rules and layout specifications. When Claude then creates presentations or documents, Anthropic says, it applies those standards automatically. The person asking for a deck or a report does not have to explain the colors, type rules or layouts each time.